The **Enterprise Frontier Safeguards** card is the control that turns on EFS, a beta feature, for a single Claude Platform on AWS workspace. It appears on the Data retention page of the Claude Console after you switch the selector at the top from **Organization** to the workspace. Selecting the card is only the first step. You then select your storage and, if you want one, attach your own encryption key. Remain on the page through all of these choices and save a single time, as the last step.